**Q: Which platforms charge the 1.1x price for keeping Claude inference in the United States? List, please.**

Three platforms charge it through the `inference_geo: "us"` request parameter, on Claude 4.6 and later models:

- the first-party Claude API
- Claude Platform on AWS
- Claude Models on Google Cloud (Anthropic managed)

A fourth gets there by another route. On Claude in Microsoft Foundry, `inference_geo` is not applicable. Deployments hosted on Azure can use the US Data Zone Standard deployment type to keep inference within the United States, and those deployments carry the same 1.1x multiplier.

Amazon Bedrock and Claude Models on Google Cloud (Google managed) aren't on this list. They are partner-operated and have their own regional pricing.